**Keeping the raw input intact for batched tool calls**

One tool handler in a Python application for Claude with Amazon Bedrock has to see Claude's input in its raw structure, since it reads the list of calls from that input itself:

```python
def run_batch(tool_input):
    batch_output = []
    for invocation in tool_input["invocations"]:
```

For that reason the `run_tool` dispatcher passes the input whole and leaves off the splat operator (`**`) that it applies for other tools:

```python
return run_batch(tool_input)
```

The handler given this exception is `run_batch`, which serves `batch_tool`, the tool that invokes multiple other tools.